**Ineligible** might show on the **Enterprise Frontier Safeguards** card when your organization's policy requires Anthropic Human Review. The feature is in beta, and an admin has to change that policy to clear a Human Review error on saving a workspace. If your organization instead lacks Anthropic's approval to turn the review off, an Organization Admin accepts the terms; ask your Anthropic account team if they aren't offered. With neither cause present, reload the page and save again, and contact the account team if the error returns.